**Clearing a leftover process from a channel's port**

A process left over from a previous run can keep hold of the port that a Claude Code webhook channel listens on, such as 8788. (Such a channel, part of the research preview, is an MCP server that relays HTTP POSTs into the session.) Running `lsof -i :<port>` reveals the listener; `kill` the stale one first and restart the Claude Code session afterward. The symptom that calls for this check is `curl` failing with "connection refused", which can also mean the port simply hasn't been bound yet.